**Transcripts on a server that you run**

A transcript, the history of a session, is stored by you when you use self-hosted Claude Managed Agents. The conversation still leaves the server during normal work, because each model call carries it, including prompts, tool inputs, and tool results, to your inference provider, the service that answers those calls. What is retained from the calls depends on the terms and retention settings that apply to that provider.